# Side by side: directory endpoints and content endpoints

The Compliance API is Anthropic's programmatic route to an organization's Claude activity, users, chats, files, projects, and app sessions, built for compliance, audit, and governance work. A credential's type and its scopes decide how much of that a caller can see. Two endpoint groups behave differently inside a Claude Enterprise tenant.

A tenant consists of one parent organization, which sits at the top and centralizes identity, plus linked organizations. Linked claude.ai organizations are where users chat and store content. Linked Claude Console organizations are where users manage Claude API workloads. A Console organization lacking a parent is standalone: it belongs to no tenant and works with Admin API keys.

| | Directory endpoints | Content endpoints |
| --- | --- | --- |
| Resources | Organizations, users, roles, groups | Chats, files, projects, project attachments, sessions |
| Reach | Every linked organization, claude.ai or Console, for a key covering the parent | Claude Enterprise data only |
| Credential | Compliance Access Key with the relevant scope | Compliance Access Key with the relevant scope |

Suppose a parent has two linked claude.ai organizations and one linked Console organization. With a key that covers the parent, a user listing includes data from all three. Chat, file, and project requests return claude.ai chats, files, and projects.

The credential row is identical because of a general rule. A Compliance Access Key with the matching scope is required everywhere except in three places: the Activity Feed, flagged-message reading, and the Safety Case endpoints. The Safety Case endpoints accept some Compliance Access Keys and Console Admin API keys, so an Admin API key that works there does not open the directory or content endpoints.